Every Friday a bakery chain's agent writes next week's flour and butter order as a spreadsheet. The developer wants to fetch it and tidy up right away, and wonders whether the spreadsheet can be collected later if the fetch comes back empty.

It can't once the cleanup has run. Files that a Claude Managed Agents (beta) session produces are scoped to that session, and deleting the session permanently removes them along with its filesystem. An empty fetch is also plausible: an output file written at the end of the last turn can take a few seconds after the session goes `idle` to show up in the session's file list.

The order that works is to check that the spreadsheet is listed, download it, and only then delete the session, shown here in Python:

```python
client.beta.sessions.delete(session.id)
```